Context editing lets a conversation on Claude Platform continue while its stale tool outputs are trimmed away. It removes old `tool_result` blocks, which hold what tools returned, from the conversation history once they have served their purpose, and no restart is required. The approach fits long conversations in which early results are no longer relevant. Unlike prompt caching, which changes only what tokens cost, context editing takes tokens out of the context window.